Tomás works inside a service folder, but the bug he is chasing involves code in two sibling folders, `../apps` and `../lib`. He has been copying files from them into his project so that Claude Code can see them.

The `--add-dir` flag removes the need for copying. It gives Claude additional working directories to read and edit:

```bash
claude --add-dir ../apps ../lib
```

Claude Code checks that each path exists as a directory, so a typo in a folder name is caught. Two limits apply. First, the flag grants file access only, and Claude Code doesn't discover most `.claude/` configuration from the added directories, so Tomás shouldn't expect the setup stored in `../lib/.claude/` to carry over in full. Second, most network paths can't be added, so a share such as `\\server\share` is usually not an option.